The `matter-update` skill of the litigation-legal plugin in anthropics/claude-for-legal sets the date of a logged event to today by default and accepts an override, for example when the user is capturing something from last week. The summary of the event is a one-paragraph narrative that says what happened, what it means and any immediate implication.